Anthropic's incremental process for folding subagents into a main agent loop, recommended in an article dated October 22, 2026, has four parts. Build a small end-to-end eval. Fold in one subagent, turning it into skills and tools that the main agent uses. Keep it as a subagent only if the folded version scores worse on the eval. Then repeat the cycle with another subagent.